An engineer on a reporting team receives a single lump cost figure for her Claude for Government tenant. Leadership wants it broken out per organization, and sometimes for only a handful of them.

With a tenant usage key (beta), which reads usage and estimated cost across organizations, the Analytics API accepts three parameters that work with no other key:

| Parameter | Effect |
| - | - |
| `group_by[]=organization_id` | Splits the rows by organization. |
| `organization_ids[]` | Reads only the named organizations, up to 100. |
| `allow_excluded_organizations` | `true` reads the other organizations when the request covers an excluded one. |

Adding `group_by[]=organization_id` gives her the breakout. For the handful, she takes the `id` values from the `organizations` list in a response and passes them in `organization_ids[]`. An excluded organization is one whose own **Config** settings keep it out of these keys.